A travel marketplace wants Claude to caption hotel photos that already live at public web addresses, and later to let an agent review listings. The company works on Google Cloud, and the developer sees two Claude offerings with nearly identical names.

For image input, the words in parentheses matter. Claude Models on Google Cloud (Google managed) takes base64 image sources only, meaning image data encoded into the request body, through the Messages API. Claude Models on Google Cloud (Anthropic managed) carries no base64-only restriction and supports vision in both the Messages API and Claude Managed Agents. All models have vision on either offering.

The Anthropic managed offering fits this plan: hotel photos can go in `image` content blocks with the `url` source type, and the future agent can see pictures too. Choosing Google managed would mean downloading and encoding every photo.